Monitoring a scheduled agent in Claude Managed Agents (beta) involves three kinds of information. Changes in the deployment's lifecycle arrive as webhook events listed under Deployment events. The result of each scheduled run arrives as webhook events listed under Deployment run events. The progress of the session itself is visible through session events on the event stream or webhooks. What links a run to its session is the `session_id` field, which a successful deployment run contains once it has produced an active session.